**Skills and commands in the Kemory Plugin**

The Kemory Plugin, a Claude marketplace plugin for persistent cross-session memory, includes two skills and two commands. The skills are `kemory`, which covers using memory well, and `kemory-setup`, which covers getting connected and diagnosing problems. The commands are `/login`, for signing in to Kemory in the browser, and `/status`, for checking whether Kemory is actually working.